**Q: I figure Syracuse picked Claude purely because the model came out best in a quick comparison. Right?**

No. Anthropic's case study says Syracuse University evaluated multiple AI providers for more than a year before choosing Claude, and that model quality was only part of the decision.

Jeff Rubin, the university's Chief Digital Officer, pointed to fit with the institution's aims. "The ethical side, the safety, the values, those align with what we want to do within higher ed," he said. He also singled out the working relationship: "From the beginning, Anthropic looked at us as a partner, not a standard vendor relationship."